**Tracing "What is 2 + 3?" through a hand-written tool loop in Go**

This walk-through follows one question through a manual tool loop, meaning a loop in which your code calls the Claude API, runs the requested tools and sends the results back. It uses the Anthropic Go SDK and a custom tool named `add`.

The tool starts as an `anthropic.ToolParam` called `addTool`. The `Tools:` field does not take it bare, so it is wrapped in the union first:

```go
tools := []anthropic.ToolUnionParam{{OfTool: &addTool}}
```

Suppose the first response asks for `add`. The response is a `Message`, while the history holds `MessageParam` values, and `resp.ToParam()` does the conversion. The stop reason then decides whether the loop goes on.

```go
messages = append(messages, resp.ToParam())
if resp.StopReason != anthropic.StopReasonToolUse {
    break
}
toolResults := []anthropic.ContentBlockParamUnion{}
for _, block := range resp.Content {
    switch variant := block.AsAny().(type) {
    case anthropic.ToolUseBlock:
        var in struct {
            A int `json:"a"`
            B int `json:"b"`
        }
        if err := json.Unmarshal([]byte(variant.JSON.Input.Raw()), &in); err != nil {
            log.Fatal(err)
        }
        toolResults = append(toolResults,
            anthropic.NewToolResultBlock(block.ID, fmt.Sprintf("%d", in.A+in.B), false))
    }
}
if len(toolResults) == 0 {
    break
}
messages = append(messages, anthropic.NewUserMessage(toolResults...))
```

`block.AsAny().(type)` reveals which variant each `ContentBlockUnion` holds. For the tool call, `variant.JSON.Input.Raw()` gives the input as a raw JSON string, which `json.Unmarshal` decodes. The sum, `"5"`, becomes a `tool_result` block through `NewToolResultBlock(id, content, isError)`, and `NewUserMessage` makes it the next user turn.

On the second pass, a stop reason other than `anthropic.StopReasonToolUse` ends the loop. A loop that also uses server-side tools checks `anthropic.StopReasonPauseTurn` before this point and re-sends the request to continue.